The only quality check for a language-flashcard generator is its founder skimming a few cards each morning. A Claude API cost pass has flagged a cheaper model tier as promising, but the change is tagged *needs an eval*, so it sits unapplied.

Model choice is a tradeoff lever: it exchanges cost for intelligence, and in the `/claude-api cost-optimize` workflow it stays a proposal until an eval can show whether the pass rate holds. The workflow includes a minimal eval recipe, and `/claude-api build-eval` builds a fuller eval than that recipe. The report names it as the eval prerequisite in its next-step section:

```
/claude-api build-eval
```

Once the eval exists, the founder can measure the model change against it, stepping down one notch at a time and keeping or reverting each step.